# The three connector labels in Claude

A connector gives Claude tools that are exposed by a server. The Connectors Directory lists connectors from Anthropic and from third-party developers, and each entry shows how much Anthropic has reviewed it. Three labels describe the level of review: Verified, Community and Custom.

**Verified** marks the closest review. Anthropic has tested the connector's tools for quality and compatibility, and the connector met the Software Directory Policy requirements at the time of review. A checkmark appears next to its name. The checkmark is not a security audit and does not guarantee how the connector will perform, since the developer operates the connector and controls its tools, which can change after review.

**Community** applies to a connector that a third-party developer built and that Anthropic screened before listing without reviewing it in depth. Anthropic doesn't control the tools that a Community developer makes available and can't guarantee that they will work as intended or stay the same. For that reason, users should connect only to developers they trust.

**Custom** describes a connector that the user added personally. Anthropic hasn't reviewed it. While a Custom connector's MCP App is open, Claude can mark the connector **Unverified**.

The label has practical effects beyond describing the review. It influences how a connector is displayed and discovered in the directory. It also affects some of what the connector can do in Claude, such as whether an MCP App's embedded websites and entry points are available.